**Answering a question hours later**

Before a long afternoon of interviews, engineering manager Lena kicks off a cleanup task with `claude --cloud`. She worries that Claude will need a decision from her midway and that she will have to restart everything when she finally sits down again.

A Claude Code cloud session allows for that gap. Lena can open the session on claude.ai or in the Claude mobile app to check progress or interact with it directly, even between interviews. If Claude asks a question and the session sits idle, she can still answer when she comes back, and the session continues from her answer.

There is a limit. She can reply only up to environment expiry, so the question doesn't stay answerable indefinitely.